A skill used by four different agents in one multiagent session counts once, not four times, in Claude Managed Agents (beta). The platform gathers the skills (reusable, file-based expertise) of every agent in the session, removes duplicates, and counts what remains. That deduplicated total is the number compared against the session skill limit, which allows no more than 500.